**What benefits are claimed for connecting Claude to Zoho CRM?**

The Zoho CRM connector's listing in the Claude marketplace makes three claims. The first concerns time: users spend less of it on manual searching, data entry, and repetitive edits. The second concerns data quality, with the listing saying that data is kept "accurate and consistent at scale." The third concerns administration: setting up and administering the CRM goes faster, and it happens without switching between tools. These are the listing's own statements about the connector, which lets Claude read, update, and configure Zoho CRM through conversation.